**Encrypted versus verified: TLS from the Claude apps gateway to Postgres**

Encrypting database traffic and checking the server's certificate are separate outcomes for the Claude apps gateway. Encryption alone comes from `sslmode=require`, the mode in the Google Cloud deployment guide, which leaves the certificate unverified. To have the certificate checked as well, put the database's CA certificate in the file named by `NODE_EXTRA_CA_CERTS`, connect through a host name that the certificate lists, and change the mode inside `store.postgres_url`:

```text
sslmode=verify-full
```